Users of Mateo's command-line assistant keep quitting and relaunching the program whenever they change topics or want Claude to stop what it is doing. He would like to give them a "start over" command and a "stop" command.

Both fit the `ClaudeSDKClient` class in the Python Agent SDK. Calling `await client.disconnect()` and then `await client.connect()` on the same client starts a fresh session with the previous context cleared. Calling `await client.interrupt()` stops the current task.

```python
async def handle_command(client, user_input):
    if user_input.lower() == "interrupt":
        await client.interrupt()
        print("Task interrupted!")
    elif user_input.lower() == "new":
        await client.disconnect()
        await client.connect()
        print("Started new conversation session (previous context cleared)")
```

Mateo doesn't need to construct a second client for the reset. Interrupts are supported by `ClaudeSDKClient` but not by the standalone `query()` function, so the stop command requires the client.